`tool_choice` set to `auto` is the basis for tool calling on Claude Mythos 5.2 (`claude-mythos-5-2`), where the forced values `any` and `tool` return a 400 error. Pair `auto` with an explicit instruction and tools marked `strict: true`, or switch to JSON outputs. Neither strict tool use nor JSON outputs is available for this model in an organization with customer-managed encryption keys. Such an organization stays with `auto` and the instruction, and checks the tool input in its own code.